Assigning a bucket to a workspace for Enterprise Frontier Safeguards (EFS, in beta) takes two steps in the Claude Console. First, connect the bucket on the Data retention page, under **Storage destinations**. Second, choose it for the workspace in **Safety Case and Transcript storage** or in **Sealed Safety Data storage**. A bucket connected through the first step is what the Console calls a storage destination.